Consider a workload of one million input tokens and one million output tokens. At $8 USD for the input and $40 USD for the output, it costs $48 USD on Claude Fable 5.2 or Claude Mythos 5.2. The same volume costs $60 USD on Claude Fable 5.1 or Claude Mythos 5.1, which charge $10 USD and $50 USD. Prompt cache reads are priced by model: $0.20 USD per million tokens on the two 5.2 models, against $0.25 USD on the two 5.1 models.